The creator of a podcast-transcription agent needs to halt it from her laptop. Her company's self-hosted Claude Managed Agents server uses single sign-on, and her shell still has a server key exported from earlier testing.

She needs a single sign-on token, and the terminal login command prints one when she adds `-print-env`. She gives that command either the server's `https://` address or a port forward to `127.0.0.1`.

Next she prepares a terminal that points at the server. With a token, `ANTHROPIC_API_KEY` must be unset there, and the token goes in `ANTHROPIC_AUTH_TOKEN`:

```bash
unset ANTHROPIC_API_KEY
export ANTHROPIC_AUTH_TOKEN="<the printed token>"
```

Her pause request, and the requests after it, then carry `Authorization: Bearer $ANTHROPIC_AUTH_TOKEN` in place of the `x-api-key` header. As the agent's creator, she holds a token that qualifies for the pause.